`type` values are open-ended in six places in the Claude Tag API (in beta, for Claude Enterprise organizations only). They might gain values at any time on these objects:

* A guest policy
* A reply mode
* A setting's source
* A Bundle target
* A credential's authentication
* A domain entry's action

When one of these fields holds something your code doesn't recognize, accept it as a plain string rather than failing on it.